The judge in the recorded evaluation of the Claude Cookbook retrieval augmented generation (RAG) guide from July 2024, Claude 3.5 Sonnet, separated critical factual errors from harmless omissions. It failed an answer that gave June 20, 2024 as the date for both Claude 3.5 Sonnet and tool use, since those were separate releases with different dates. It passed an answer about the Claude.ai and Claude iOS app launches that left out the months but correctly placed Europe before Canada.